**One status line command for Windows, with or without Git Bash**

Suppose you wrote your Claude Code status line as a `.ps1` file and want it to run on Windows no matter which shell handles the command. That shell is Git Bash if it is installed and PowerShell if it is absent. Calling the script through the `powershell` executable covers both routes. In settings.json, set the `statusLine` field's `type` to `"command"` and point `command` at the script:

```json
{"statusLine": {"type": "command", "command": "powershell -NoProfile -File C:/Users/username/.claude/statusline.ps1"}}
```